**I'm new to Anthropic's theme-factory skill and I like the look of Tech Innovation. Does it pair two unrelated typefaces for titles and paragraphs, the way a lot of slide templates do?**

It doesn't. Both fonts in the Tech Innovation theme carry the DejaVu Sans name. Headers are set in DejaVu Sans Bold, and body text is set in DejaVu Sans.

The theme, defined at `skills/theme-factory/themes/tech-innovation.md` in the anthropics/skills repository on GitHub, lists those two choices under its Typography heading. On a slide for a software launch, for example, the title would use DejaVu Sans Bold and the explanatory text beneath it would use DejaVu Sans.